**Q: What's the minimum set of AI policies we should have written down before deploying agents?**

A: Anthropic's "Zero Trust for AI agents" guide answers this in its Foundation tier, the minimum viable level for smaller deployments or initial implementations. The governance capability there is documented acceptable use and incident response policies, and it has four parts:

- Define acceptable AI use cases and prohibited activities.
- Establish incident response procedures that address agent compromise.
- Document who approves agent deployments.
- Address Shadow AI, where employees use LLMs without IT approval.

For most organizations, the guide notes, Foundation will only satisfy the risk requirements of small businesses and teams.